Windows users on Arm computers received two additions in Claude Code 2.1.334, a release of Anthropic's agentic coding tool that lives in the terminal. One is a slash command and the other is a flag on the `claude` executable. Their names are `/desktop` and `claude --desktop`. Linux desktops got the same pair one version later, in Claude Code 2.1.335, so Arm support on Windows came first.